**Q: Isn't a role prompt for Claude just a name plus a vibe? I've never seen one that spells out the actual work.**

A role can include concrete duties, and Anthropic's AcmeBot example for an enterprise chatbot does exactly that. After naming the persona, its system prompt writes "Your role:" and lists the work:

```text
    - Analyze technical documents (TDDs, PRDs, RFCs)
    - Provide actionable insights for engineering, product, and ops teams
```

The first duty names the task and the three document types involved: TDDs, PRDs and RFCs. The second names the output, actionable insights, and the teams that receive it: engineering, product and ops. Tone appears as a separate third bullet, "Maintain a professional, concise tone", so the duties stand as their own part of Claude's role definition.